`between_tools`, not `"disabled"`, is the thinking type to send when Claude Sonnet 5.5 should reply without thinking first. It works when effort (the token-spending level in `output_config.effort`) is `low`, `medium` or `high`. It returns a 400 error at `xhigh` or `max`, and also when a per-message `output_config.effort` sets a different level mid-conversation. Use adaptive thinking, the default, in both cases. A valid combination of Messages API fields:

```json
{
  "model": "claude-sonnet-5-5",
  "thinking": {"type": "between_tools"},
  "output_config": {"effort": "low"}
}
```